Claude Code responds more slowly and uses more tokens on the next response after a user switches accounts in the middle of a session. The effect matches what the Messages API does with thinking from an unlinked account. On Claude Mythos 5.2, Claude Fable 5.2, Claude Sonnet 5.5, and Claude Haiku 5.5, a thinking block (Claude's encrypted reasoning) is readable only by the account that created it or a linked one, and other thinking is dropped while the request continues.